Open, Reveal and Close are the three beats the QuickDesign skill assigns to an editorial commercial. Open (segment 1) shows the subject doing something specific that hooks attention, with posture, gaze or action that establishes the world. Reveal (segment 2) is the punchline beat, where the visual changes meaningfully through a movement, a turn, a prop shift or something new in frame; the skill says this segment must earn its existence with a beat change. Close (segment 3) is the payoff: it brings the open back, lands the call to action and leaves the viewer with the brand mark.